A leftover `ANTHROPIC_API_KEY` or `ANTHROPIC_AUTH_TOKEN` could interfere with the credential chosen in code under older Anthropic SDKs. Go v1 let those variables win over config, profile and federation options. Java v2's `fromEnv()` could send the key or token it found as well as, or instead of, the one set on the builder. The C# v13, Go v2 and Java v3 SDKs read no credential from environment variables or a profile on disk once a Claude API credential is passed in code, and in Java the position of the `fromEnv()` call makes no difference.

```go
// v2 uses the "work" profile even if ANTHROPIC_API_KEY is set
client := anthropic.NewClient(option.WithProfile("work"))
```